**Q: We have several RBAC Groups with their own Claude Code managed settings, and I want to bump one to the top. Can I send only that group's ID?**

You have to send the whole list. On the Update Claude Code Managed Settings Configuration endpoint (`POST /v1/organizations/claude_code/managed_settings/configuration`), `rbac_group_order` is an optional array of strings that names every RBAC (role-based access control) Group that has settings. Each group appears once, with the highest precedence first, so put the group you're promoting at the start and list the others after it.

The array also can't travel alone. `rbac_group_order` requires `rbac_group_order_version`, the version string from the read your change is based on, and that parameter in turn requires `rbac_group_order`. The Claude Code Managed Settings API is in beta, limited to Claude Enterprise organizations, and needs the header `anthropic-beta: ce-claude-code-managed-settings-2026-10-06`.